# Briefing: how `quote-build` handles incomplete data

`quote-build` is a skill in the claude-for-manufacturing plugin that reads the consolidated dataset, the joined file produced by `data-consolidate`. It works down a ladder of bases for a figure, moving to a lower rung when a higher one is unavailable. The consolidated dataset contract spells out what each gap means.

**Missing tabs.** With no `routings` tab, the hours ladder starts at closed-job actuals or below. The tab is named as missing and is never read as meaning no operations. With no `operation_actuals` tab, the ladder has no rung 2, and that tab is likewise named missing.

**Superseded routings.** When `routing_mismatch` is `revision_mismatch`, the routing is not a basis for the revision being quoted. It may be displayed as superseded, but no price is built from it.

**Uncertain time units.** If `run_time_unit` is `undeclared` or `time_unit_flag` is set, the value is reported in the unit it arrived in. It feeds no comparison and no hours figure until the plant says what the unit is.

**Doubtful actuals.** An actual whose `actuals_confidence` is `probable_standard` remains on its tab and is shown, yet it never ranks above a geometry-derived estimate. A null `actual_setup_hours` leaves the setup and run split unknown for that work order, and the split is never re-amortized as if it were known.

**Null costs.** Since version 6, `production_work_orders` has nullable closed-job cost columns such as `actual_material_cost` and `actual_labor_cost`. A null means that cost is not on file for the work order. `quote-build` takes the next rung for that line, says so, and never reads the null as zero cost.

**Null links.** On the same tab, a null `sales_order` makes commitment impact "not traceable: the source holds no work order to sales order link". The link is never guessed from part and customer.